Usage limits and length limits are two separate kinds of limit in Claude. Usage limits control how much a person can use Claude across all their conversations, so they concern quantity over time. Length limits control how long any single conversation can become, so they concern the depth and complexity of an individual conversation. Length limits relate to the context window, the amount of information Claude can work with in one chat.